An application that shows a continuously refreshed progress view, instead of printing one log line per event, has to remember each task's current state. In the Claude Agent SDK that state is built from the `TaskCreate` and `TaskUpdate` tool calls in assistant messages, held under each task's ID, and redrawn as a summary after every change. A small application-defined class, `TaskTracker`, holds that map. On models without the Task tools by default, the session must opt in, for example with `CLAUDE_CODE_ENABLE_TODO_TOOLS=1` in `env`. In Python the class starts like this:

```python
class TaskTracker:
    def __init__(self):
        self.tasks: dict[str, dict] = {}
        self.pending_creates: dict[str, dict] = {}
```